The Datadog connector for Claude has two incident tools, `search_datadog_incidents` and `get_datadog_incident`. The first name uses the plural "incidents" and the second the singular "incident." Both appear among the 24 tools on the connector's Claude marketplace listing, where its purpose is given as debugging and resolving issues using Datadog telemetry.